**Should the scanner licenses be cancelled?**

After a scan in Claude Code turned up several vulnerabilities, a startup CTO named Rafael starts drafting a cancellation email for his static analysis and dependency scanning subscriptions. One tool seems simpler than three.

The Claude Security plugin doesn't replace existing source-code security tools, so Rafael should keep them. The plugin is meant to run alongside static analysis, dependency scanning, and code review.

The reason lies in how each kind of tool works. The Claude Security plugin reasons about code the way a human security researcher would. His existing tools provide deterministic checks, covering language-specific rules, supply-chain checks, and policy enforcement in CI. The two approaches complement each other. Rafael's setup is therefore his current scanners and code review as before, plus the plugin's multi-agent deep scan of a repository or diff when he wants one.